**Q:** How big is the spread in thinking between easy and hard prompts? Any real numbers?

**A:** One test at the default effort gives a sense of scale. Asking for a capital city used 0–6 thinking tokens, while a pricing problem with two options used 90–163. Those figures come from a single test and illustrate the range; your requests will differ.

The gap comes from how adaptive thinking works on supported Claude models such as Claude Opus 5.6 and Claude Sonnet 5.6. Claude weighs how complex the input is and whether reasoning would make the answer better. A factual question can come back with no thinking block at all, and a multistep problem gets a long one.